Notion's task board, built on Claude Managed Agents (Anthropic's APIs for building and deploying agents), acts as an orchestrator. A user creates a task and moves it to "ready to start," which invokes a Claude session. Claude then picks up context from connected pages, the design system, API docs and product requirements documents. Product manager Eric Liu said customers are not limited to one task: they can kick off 30 or 40 jobs at the same time, and Notion's platform routes them to the right person for approvals.